**Q: I keep seeing prompts with words in angle brackets, like `<new_policy>`. What are those, and do I need them?**

Those are XML tags. In a prompt for Claude, an XML tag is a label in angle brackets that shows Claude what a given part of the prompt is. A tag named `<new_policy>`, for example, marks the text it wraps as the new policy.

They help when your prompt has several parts. A typical case in an app built on Claude Platform is a prompt that contains your instructions plus a document for Claude to read. With a descriptive tag around each part, Claude can tell the parts apart instead of working out from context which text plays which role.